**Decision Guide: Does Subtext Fit a Team's Setup?**

Subtext is a connector in the Claude marketplace. The questions below match a team's situation against what Subtext's listing says about the product.

*Who is meant to read the sessions?* Subtext is session replay designed for agents rather than people. After it is connected, Claude agents open real production sessions and investigate them directly, so the workflow involves no video to watch and no timeline to scrub. It suits a team that wants an agent to do the investigating.

*Which agent does the team run?* Claude Code works with Subtext, and so does any agent compatible with MCP (Model Context Protocol). Users bring their own agent harness, the software that runs the agent, and Subtext supplies the session context.

*How does adoption start, and how is it priced?* Installation is code-first and signup is self-serve. There is a free tier, which the listing describes as generous, and pricing is usage-based.

*Does the team want all sessions or a sample?* Sampling means recording only a share of sessions. Subtext captures every session without it, so that, in the listing's account, a critical user experience or bug report is never missed. Agents then review the sessions that matter most. The listing presents this arrangement under the label "Cost-effective."

*What controls exist for sensitive data?* For privacy in production, Subtext equips agents with precision tools to mask or exclude sensitive fields. It also provides agent-friendly DLP (data loss prevention) scanning tools over MCP.